Claude Fable and Claude Mythos mirror each other, version by version, in the compatibility lists of the Claude API's advisor tool (beta). At 5, 5.1 and 5.2, the two models accept identical advisors when they act as executor, the model doing the task. They also serve identical executors when they act as advisor, the model being consulted. Cross-pairing within a version is supported as well: `claude-fable-5-1` can advise a Claude Mythos 5.1 executor, and `claude-mythos-5-1` can advise a Claude Fable 5.1 executor.